**So if a round only has an announcement date, the S&P Global funding-digest slide shows that date and puts a dash for the close date?**

That's right. The funding-digest skill in the partner-built S&P Global plugin treats dates as required: the announcement date (when the round was publicly announced) and the close date (when it officially closed) must always appear in the final slide's deal table. When only one of the two is available, the skill shows it and marks the other as "—". The rule applies in either direction, so a round with only a close date gets the dash for its announcement date.